`claude.googleapis.com` is the host that appears in request URLs for Claude Models on Google Cloud (Anthropic managed). Code on that platform also uses an SDK client with `GoogleCloud` in its name, spelled `googlecloud` in Go. Vertex AI code shows different markers: a client name containing `Vertex` (`vertex` in Go) and a host containing `aiplatform`, for example `aiplatform.googleapis.com`. These markers are useful because "Claude Models on Google Cloud", with the parenthetical dropped, covers both offerings and settles nothing alone.